`Fiat Value` is column L of the TRES Finance bulk transaction upload CSV and the only optional column. It does not appear in the "Missing required column(s)" error. Even so, the `tres-upload-tx-header-validation` skill in the TRES Finance plugin for Claude Code says to include `Fiat Value` in the header so that the template stays aligned. The cells under it may be left blank.